**Carrying on with a different account after being signed out**

Halfway through refactoring a billing module, Priya's claude.ai login in Claude Code expires. She is on her company's Team plan, and she also has a Claude Console account. She would like to finish the task on that account without signing in to claude.ai again.

Claude Code allows this: after a claude.ai login expires, a user can switch to Claude Console billing instead of signing in again. Two things matter before she does it.

First, she is on a Team plan. Team and Enterprise users should ask their administrator first, because the organization may restrict which credentials they use.

Second, if she continues the existing conversation, its earlier messages go to her Console organization.

With her administrator's approval, she sets `ANTHROPIC_API_KEY` to a Console key or `ANTHROPIC_PROFILE` to a signed-in profile, then restarts Claude Code.